Suppose Chrome connects automatically in Claude Code because you turned on **Enabled by default**, but today's terminal task has nothing to do with a browser. There is no need to open `/chrome` and switch the preference off, then back on later. You can launch one CLI session with no Chrome connection while the saved setting stays on for future sessions. The command that does this is `claude --no-chrome`.